**Generating a manifest and packing a `.mcpb` file**

Turning a stdio MCP server into a Claude Desktop extension involves two tool-assisted jobs: producing the `manifest.json` and packing the server and manifest into an MCP Bundle. Running `mcpb init` handles the first job and `mcpb pack` handles the second. Both commands belong to the MCPB CLI, which comes from the npm package `@anthropic-ai/mcpb`.

```bash
npm install -g @anthropic-ai/mcpb
mcpb init
mcpb pack
```